`display: "titles"` in the `thinking` field only yields thinking titles when the Claude Messages API request streams. Thinking titles are beta status lines that report what Claude is working on, and they need the `thinking-display-titles-2026-12-01` beta on each request. If a request can't get titles, with a non-streaming call as one example, the API handles `"titles"` as though the value were `"omitted"`. A missing beta header is a different case and returns a 400 error.